**Expiry of Workload Identity Federation tokens after tunnel setup**

Workload Identity Federation tokens are short-lived credentials, valid for 1 hour by default. In the programmatic-access Docker Compose install of MCP tunnels on Claude Platform (research preview), the setup component relies on Workload Identity Federation to fetch the tunnel token and register the CA. The federation tokens expire automatically, so completing setup leaves none of them to revoke.